**Claude Code and Cowork before the local-mode HIPAA configuration**

In a HIPAA-enabled Claude Enterprise organization, Claude Code and Cowork have limited coverage until the Primary Owner applies the HIPAA configuration to Claude Code (local mode: the terminal and Claude Desktop's Code tab) and Cowork (local mode: Claude Desktop). Until then, Cowork is available but not covered under the Business Associate Agreement (BAA). Claude Code is covered only with zero data retention (ZDR) enabled, and ZDR is available on qualified accounts only. Without ZDR, Claude Code is also available but not covered. Protected health information (PHI) must not be used with a product that isn't covered.